A 400 error that appears right after migrating from Claude Sonnet 5 to Claude Sonnet 5.5 may come from forcing the model to use a tool. Claude Sonnet 5.5 does not accept forced tool use, so look at the request's `tool_choice` setting. The two types that trigger the error on this model are `any` and `tool`.